Progress carries over from one deletion attempt to the next. Imagine a project with many sessions in claude.ai's new projects experience: the first request deletes part of them and ends in a 429, and a later request returns 200. Whatever the first request removed remained deleted in between. The same holds after a 503 that has no error code. Large projects can therefore need several calls to Delete project, the Compliance API endpoint available only to Claude Enterprise organizations.